**Don't caching and token counting live under `client.beta` in the Anthropic TypeScript SDK? I was about to hunt for the right beta flags.**

You can skip that search. Both Claude API cost strategies are reached through the regular `client.messages` namespace. Prompt caching, which lowers the cost of repeated context after the first request, is `client.messages.create` with a `cache_control` field. Token counting, which reports input size before you send a request, is `client.messages.countTokens`.

```typescript
const countResponse = await client.messages.countTokens({
  model: "claude-opus-5-6",
  messages: messages,
  system: system,
});

const response = await client.messages.create({
  model: "claude-opus-5-6",
  max_tokens: 16000,
  cache_control: { type: "ephemeral" },
  system: system,
  messages: messages,
});
```

Neither call goes through `client.beta.messages`, and neither passes a `betas` array.